**Q: We pay a lot of vendors by card, and I like to know which card a charge went on. How much card detail will Anthropic's small-business plugin show me?**

The last four digits. Under the plugin's shared personal-data file (`small-business/shared/personal-data.md` in the anthropics/knowledge-work-plugins repository), full card numbers, CVVs (card security codes) and expiry dates are never reproduced in any output, including chat, spreadsheets and log lines. The file explains why: "The last four digits identify a card; nothing more is ever needed." That is enough to tell which card carried a charge, while the full number, the CVV and the expiry date stay out of whatever a skill writes.